Reading, changing and removing one memory store in Claude Managed Agents for Amazon Bedrock (beta) are three operations that share a URL and differ by HTTP method. An update is sent as POST, a retrieval as GET, and a deletion as DELETE. In each case the store's ID fills the last segment of this Memory Stores API path:

```
/anthropic/v1/memory_stores/{memory_store_id}
```